**Mid-conversation tool changes leave `tools[]` untouched**

Mid-conversation tool changes, a Claude API beta (header `inline-tools-2026-09-15` or `mid-conversation-tool-changes-2026-07-01`; not on Claude Sonnet 5), work without any edit to `tools[]`. The application appends a message with the role `system` to `messages[]`, and its content holds a `tool_addition` or `tool_removal` block. In Python:

```python
{"role": "system", "content": [
    {"type": "tool_removal", "tool": {"type": "tool_reference", "name": "get_weather"}},
]}
```

A removal message like this one has a placement rule: it is either the last entry in `messages` or sits directly before an assistant message.